**Q: To avoid stack sprawl, can I edit my current CloudFormation stack so it targets the new Enterprise Frontier Safeguards bucket?**

**A:** Don't do that. Updating the existing stack to point at a new bucket makes Anthropic lose access to the old bucket while it still holds your data. When you change the customer-owned Amazon S3 bucket for Enterprise Frontier Safeguards (EFS, in beta), give the new bucket a CloudFormation stack of its own and leave the original stack untouched. With Terraform, the equivalent rule is to create the new bucket in a folder of its own. The old setup has to stay intact because new Sealed Safety Data can still arrive in the old bucket for a while after you switch workspaces over.